The `"server-tool"` definition was sketched in SEP-1577 (Sampling With Tools, created 2025-09-30) as a possible follow-up for Model Context Protocol (MCP) sampling, outside the SEP's scope. A server would use it to allowlist its own tools in a sampling request, letting the client call them itself in an agentic loop:

```typescript
{
  type: "server-tool"; // MCP tool from same server.
  name: string;
}
```

With this arrangement the server would not have to call tools on its own or inject tool results into follow-up sampling calls.